How much material would Claude actually have to work with? A graduate student in pharmacology asks this before adding a biomedical data tool to his setup, because his thesis needs more than journal articles. The Claude marketplace listing for the Amass Connector gives a figure: 60M+ cross-linked life science records that Claude can search and reason across from a single connector. Amass counts several kinds of record in that total: peer-reviewed publications, conferences, clinical trials, drugs, genes, regulatory approvals and patents. For the student, this means that the papers he reads, the trials that test a compound and the patents around it all fall within the record types that the Amass Connector says it covers.